Fatima's platform team sets review rules for many repositories through one shared policy. The documentation team asks to have its repository left out, and editing files inside that repository alone won't accomplish it.

The shared rules are a Claude Approvals organization policy. Claude Approvals is the check on GitHub pull requests that reports who still has to approve. To exclude one repository, Fatima works in the policy's config repository and adds an entry to the `paths` of every organization rule, alongside the entries already there:

```yaml
paths:
  - "!org:<repository>/**"
```

She replaces `<repository>` with the repository to exclude and repeats the edit in each rule. This exclusion is needed both when a repository keeps Approvals in observe mode so the check normally stops blocking, and when a team turns Approvals off by deleting its policy files.